A backend developer weighing a job at a fintech vendor is tired of spending her weeks patching one-off exceptions. She wants to know whether building on agents changes what engineers do all day.

Parcha's team described such a change in Anthropic's customer case study. Parcha builds AI compliance products for banks and fintechs. "Before the Agent SDK, a significant part of our energy was spent on dealing with edge cases and building rigid workflows that, while they solved the problem for most of our current customers, were very hard to generalize to a broader set of use cases," the team said.

Parcha made the Claude Agent SDK a key component of its agentic engine. The case study reports that its engineers now focus on building tools and LLM (large language model) applications that solve real problems while strengthening regulatory programs.